# Questions about older and newer keys in Claude Desktop configuration

**Is `disableDeploymentModeChooser` the current way to hide Claude.ai sign-in in Claude Desktop on third-party (3P) deployments?**
`deploymentMode` has replaced it. The older boolean, labeled "Disable Claude.ai sign-in", dates from version 1.3834.0 and defaults to false. When it is on, the login screen shows the configured provider alone. The equivalent of its `true` is `deploymentMode` set to `3p`.

**Which key wins when both are present?**
A `deploymentMode` of `3p` or `1p` takes precedence. Releases before 4.16336.0 do not read `deploymentMode` at all.

**Can a bootstrap server or the Admin Console set these keys?**
The Admin Console offers neither. A bootstrap server, which returns configuration keys to the app, can change `disableDeploymentModeChooser`. It cannot change `deploymentMode`, which Claude Desktop accepts only from an MDM profile or the local configuration file and ignores in a bootstrap response.

**What does `deploymentMode` offer besides `3p`?**
It is an enum that selects the third-party setup only, Claude.ai only, or each person's choice at sign-in. With `1p`, Claude.ai sign-in is always used, even if a connection is named, and neither a Claude API account sign-in nor a user's own setup is available. The third value, `any`, equals not setting the key.

**Does `requireCoworkFullVmSandbox` still put tools in a VM?**
Not on third-party deployments, where Claude Desktop has stopped reading the key and ignores whatever value it holds. The boolean (default false, since version 1.2581.0) was described as moving tools from the host into an isolated VM, at the price of slower file access and no host-process tools. It is deprecated, unavailable in the Admin Console, and should be deleted from the configuration.